**Our CI pipeline should fail fast when someone typos a Claude model ID in the config. Is there something official to check against?**

Use the Models API. When it became available in the Claude API without a beta header on December 17, 2024, Anthropic gave three uses for it: querying the available models, validating model IDs, and resolving model aliases to their canonical model IDs. Validation is the one that your CI step needs, since it tells you whether the configured ID is a valid one. If the config holds an alias, which is an alternate name for a model, the Models API can also resolve it to the canonical model ID.